**Comparison: How Five Companies Describe Control in Claude for Financial Advisors**

Claude for Financial Advisors is Anthropic's offering for advisory teams. Five statements quoted on its product page touch on control, but they place it differently. CRM below means customer relationship management.

| Company or product | What Claude works with | Where control is said to sit |
|---|---|---|
| Salesforce | Client relationships that firms have built on its platform | Permissions and controls the firms already have in place |
| Orion | A firm's portfolio and CRM data | The firm's existing permissions and controls |
| SS&C Black Diamond Wealth Solutions | Client and portfolio information | With the advisors |
| Wealth.com | Clients' estate and tax positions | Figures that trace to their documents |
| Mercer Advisors | Clients' financial lives | The advisor's judgment and accountability |

Salesforce and Orion both point to rules that a firm has already set. Salesforce says that connecting it to Claude lets client relationships travel with the advisor, and Orion says its plugin feeds meeting prep, follow-up drafts and pipeline review.

Two statements place control with a person. The partner statement about SS&C Black Diamond Wealth Solutions says the connection lets advisors bring information into their workflows and reduces preparation time while they remain in control. Mercer Advisors, which describes itself as building family offices aligned with client interests, says judgment and accountability stay with the advisor as Claude helps its teams.

Wealth.com stresses traceability. It says advisors trust it as the system of record for estate and tax positions, and that inside Claude this record can answer questions directly, "with every figure tracing back to the source document that produced it."